**Skill (MCP Skills extension)**

A skill, in the Model Context Protocol (MCP) Skills extension, is a directory that contains a `SKILL.md` file and, optionally, supporting files. It follows the Agent Skills specification at agentskills.io/specification. A `code-review` skill, for example, can hold `SKILL.md` plus `references/checklist.md`. The extension, `io.modelcontextprotocol/skills`, defines how such skills are discovered and retrieved over MCP.